A repeat scammer keeps returning to the classifieds site that Hana moderates, while a trusted seller was barred by mistake. She wants to shut out the first and let the second back in. The Didit plugin in the Claude marketplace lists six relevant tools for the Didit MCP server, which connects Claude to Didit's identity and fraud tools:

```
didit_blocklist_add
didit_blocklist_get
didit_blocklist_remove
didit_allowlist_add
didit_lists_create
didit_lists_delete
```

Three concern the blocklist: add, get and remove. One, `didit_allowlist_add`, concerns the allowlist. The last two, `didit_lists_create` and `didit_lists_delete`, concern lists. Judging by the names, Hana's scammer matches `didit_blocklist_add` and her wrongly barred seller matches `didit_blocklist_remove`.